An interior design studio's Python backend makes two kinds of Claude Opus 5.6 calls: a chat that withdraws its `order_sample` tool after a project closes, and a job that produces a client PDF. The developer routed both through `client.messages.create` and can't find types for the block that withdraws the tool.

The SDKs type `tool_addition` and `tool_removal`, the blocks of mid-conversation tool changes (beta), on `client.beta.messages`. The PDF job uses Agent Skills, packaged task instructions and files, which stay on the non-beta method with no beta header.

```python
# chat: messages ends with a system message holding a tool_removal block
client.beta.messages.create(
    model="claude-opus-5-6", max_tokens=1024,
    betas=["inline-tools-2026-09-15"], tools=tools, messages=messages,
)

# PDF job
client.messages.create(
    model="claude-opus-5-6", max_tokens=16000,
    container={"skills": [{"type": "anthropic", "skill_id": "pdf", "version": "latest"}]},
    tools=[{"type": "code_execution_20260521", "name": "code_execution"}],
    messages=pdf_messages,
)
```

On Bedrock Mantle and Vertex, the chat call's header is `mid-conversation-tool-changes-2026-07-01` instead.